Valuation ranges are only as firm as the assumptions under them, and an analyst may defend some inputs differently than the first pass did. To test this before the model shapes a final number, ask for the scenarios again under harsher conditions, with the discount rate raised and the probability of success lowered, and ask which boundaries between scenarios shift furthest. Follow-ups of this kind treat the initial memo from Claude as a draft to build on, not as finished due diligence.